Claude Fable 5.1 was measured on Anthropic's SWE-bench Pro subset of coding problems in one run at its default effort, on August 26, 2026. Counted over the 478 problems that Anthropic uses for its Claude Opus 5.5 comparisons, Claude Fable 5.1 solved 92.3%. Its cost was $1.19 USD per solved task. The score is not comparable to the public SWE-bench Pro leaderboard, since the subset was selected for compatibility with Anthropic's evaluation harness.